Deciding who belongs to a team on Claude's Team or Enterprise plan falls to the customer organization. The same organization tells Anthropic how the data its Users submit can be used. Both powers follow from a single designation in Anthropic's Commercial Terms of Service: a commercial customer that creates a Claude for Work account is the data "Controller," the party that maintains control over its Users' data.